A tooling engineer at a chip-design company starts reading local Claude session messages on Friday afternoon, saves the position, and resumes on Monday. She needs to know whether the saved position survives the weekend.

On the Compliance API's local session messages endpoint it does not. A walk, meaning one pass through the pages, has `page` tokens that expire 24 hours after its first page. She can finish or resume inside that window, or begin again on Monday with no `page` parameter.

The local session list behaves differently. It still accepts an older `page` token, but re-evaluates it against the current retention boundary, and sessions can be skipped as a result. A successful response on Monday would therefore not prove the list is complete, so list walks should also finish within 24 hours.